**Q: Two Claude Code plugins I want to use both ship a skill called `hello`. Won't one overwrite the other?**

They won't collide. Claude Code puts the plugin's name in front of every skill and agent that the plugin provides, joined with a colon. A `hello` skill inside a plugin named `my-plugin` is run like this:

```text
/my-plugin:hello
```

The second plugin's `hello` skill carries that plugin's name instead, so the two commands stay distinct and both are available. The prefix comes from the `name` field in the plugin's manifest, the `plugin.json` file. If you move a standalone skill into a plugin, remember that its command picks up this prefix too.